One slow call holds back every other result of the same turn when an application uses ordinary tool results on the Claude Messages API. If Claude requests a quick lookup and a multi-minute build together, it sees neither result before the build returns. The fix is to give the build call an immediate answer that marks it as still running, so that Claude can continue, and to send the build's outcome afterward. The Messages API feature that allows this is called async tools.